Creating the customer record took one SDK call in a Python sales-call coaching service, so its developer expects an equally tidy method for starting the customer's approval and can't find one.

None exists. No Anthropic SDK covers `auth.claude.com`, so the OAuth calls in Linked billing (the Claude Platform OAuth beta for billing Claude API requests to a customer's organization) are plain HTTP requests. In Python, `httpx2` comes with the Anthropic SDK and does the job. Here `body` is a dictionary of the fields for the pushed authorization request, the call that sends the approval's details from your back end:

```python
import httpx2  # comes with the Anthropic SDK

response = httpx2.post(
    "https://auth.claude.com/v1/oauth/par",
    json=body,
    timeout=10,
)
if not response.is_success:
    raise RuntimeError(f"Request failed: {response.status_code} {response.text}")

request_uri = response.json()["request_uri"]
```

The later code exchange with `auth.claude.com` is also sent over HTTP.